**Comparing the Two Skills in OpenAI Ads by Markifact**

The plugin OpenAI Ads by Markifact ships with two skills, getting-started and openai-ads, alongside a Markifact connector that connects to api.markifact.com. The plugin's listing in the Claude marketplace gives each skill a subject and a set of occasions for using it, and the two descriptions divide the work differently.

| | getting-started | openai-ads |
|---|---|---|
| Subject | How to use the Markifact plugin | Working with OpenAI Ads (ads in ChatGPT) through Markifact |
| What it covers | Discovering and running marketing operations, selecting connections and accounts, working with files | Reports, account audits, product feeds, pixels, audiences, and creating or changing campaigns, ad groups, ads and budgets |
| When to use it | Onboarding, or guidance on the plugin's workflow | OpenAI Ads tasks of the kinds listed above |

The getting-started skill is instructional. Its description opens with "Learn how to use the Markifact plugin," and it speaks of marketing operations, connections, accounts and files in general terms, without naming ad formats or campaign parts.

The openai-ads skill is tied to one advertising channel, the ads shown in ChatGPT. Some of its uses look at an account, such as OpenAI Ads reports and account audits. Others create or alter things, such as campaigns, ad groups, ads and budgets. Product feeds, pixels and audiences also fall within its scope.